**I'm new to competition proofs. Mine breaks into five cases, and I believe the math-olympiad skill would want each one named and the important one pointed out at the start. Have I got that right?**

That matches the guidance. `presentation_prompts.md`, the presentation guide for Anthropic's math-olympiad skill, describes an "unlabeled case split" with the example of five cases that give no indication of why there are five or what distinguishes them. The presentation agent, which works on a proof after it is verified correct, should fix this in two ways. It names the cases, and it says upfront which case carries the content.